**Q: I picked a repo for a channel directly on Claude Tag's GitHub page, with no bundle involved. How do I switch it to read-only?**

On the GitHub page, changing a repository that's already picked takes two saves. As an Owner or Claude Tag admin, go to **Organization settings > Claude Tag**, select the **Claude's connectors** tab under **Claude's access**, and open **GitHub**. In the place's **Access** column:

1. Clear the repository and click **Save changes**.
2. Select it again, select **Read-only** in the menu beside it, and click **Save changes**.

A repository you haven't picked yet needs only one pass: select it, select **Read-only** in the menu beside it, and click **Save changes**. **Every repository in** grants and repositories on a registered GitHub Enterprise host always stay **Read and write**.